**Tracing a refused fetch in a multiagent thread**

To find out why a subagent cannot fetch a site, look beyond that subagent's definition. Claude Managed Agents (beta) enforces every applicable domain list on a thread simultaneously. The restriction may come from the session's agent, whose current lists count. It may come from any agent that called the subagent, or from the subagent's own `allowed_domains` or `blocked_domains`. This three-way binding of `web_search` and `web_fetch` holds for agents named in the `predefined_agents` list of `subagents`.